**How do I install Zoom's Video SDK UI Toolkit in a web project that uses npm?**

Install the package, then import the module and its stylesheet. The web version of the Zoom Video SDK UI Toolkit, a pre-built video chat interface, is installed with this command:

```bash
npm install @zoom/videosdk-zoom-ui-toolkit --save
```

The reference in the partner-built Zoom plugin, part of Anthropic's knowledge-work-plugins repository, gives these two imports:

```javascript
import uitoolkit from "@zoom/videosdk-zoom-ui-toolkit";
import "@zoom/videosdk-ui-toolkit/dist/videosdk-zoom-ui-toolkit.css";
```

Read the two paths carefully. The module comes from `@zoom/videosdk-zoom-ui-toolkit`, while the plugin's reference writes the stylesheet path under `@zoom/videosdk-ui-toolkit`.